**I see `customer_type` can be `subscription` in the Claude Code Analytics API. So it reports everyone who signs in with a Claude plan too, right?**

It doesn't. Whichever value a record has, the Claude Code Analytics API only includes usage that was authenticated against your Claude Console organization. Someone who signs in to Claude Code with a Pro, Max, Team or Enterprise plan has their usage attributed to their claude.ai organization, and this API leaves it out.

Two separate fields are involved. `customer_type` gives the type of customer account and is either `api` or `subscription`. `subscription_type` gives the subscription type reported with the usage: `enterprise`, `team`, or `null` when none exists. Make that column nullable, because a record like this is valid:

```json
"customer_type": "api",
"subscription_type": null
```